**`HKLM` policy and Claude Code start-up on Windows**

An `HKLM` policy, meaning managed settings stored in the Windows registry under that key, outranks `managed-settings.json` in Claude Code. Version 2.1.331 changed start-up on Windows where managed settings are in the registry. Its changelog advises checking those settings before upgrading, both because of that order of precedence and because a broken value can stop Claude Code from starting.